A user tells an agent on Monday how reports should be laid out, and a new session on Tuesday knows nothing about it. That is the default in Claude Managed Agents: every session opens with a fresh context, and the state an agent builds up is gone when the session finishes. When preferences, project conventions, past errors or domain background must reach the next session, the feature to use is a memory store, which is in beta and carries such information across sessions.